**Putting a workspace on a telemetry destination's list**

When a workspace needs to go onto a telemetry destination's workspace list, the Claude API handles it with a `POST` request that names both the destination and the workspace in the path:

```
POST /v1/organizations/telemetry_destinations/{destination_id}/workspaces/{workspace_id}
```

A single call puts one workspace on the list, the one given as `{workspace_id}`. This beta organization operation is called Add a Telemetry Destination Workspace.